A developer runs a hiking trip planner whose chat assistant streams its replies word by word. Users keep asking about today's conditions at a trailhead, and the developer has been pasting in results from a home-made scraper before each request.

The Claude Messages API has a web search tool that works in streaming requests, so Claude can look up current information itself while the reply still arrives incrementally. To turn it on, add this definition to the `tools` list of the streaming request:

```json
{"type": "web_search_20250305", "name": "web_search", "max_uses": 5}
```

The definition has three fields: `type` set to `web_search_20250305`, `name` set to `web_search`, and `max_uses`, here `5`. The request streams as usual, either with `"stream": true` or through the Python SDK's `client.messages.stream()`. The search call and its results appear as content blocks in the same stream of server-sent events.